Reasoning and acting are split between two components in Claude Code: a model reasons about the task, and tools act on it. Together they drive the agentic loop. Something still has to hand the model its tools and manage which context it sees, and Claude Code itself fills that role by wrapping around the model. A surrounding layer of this kind is called an agentic harness.